`managed-agents-2026-04-01` is the beta header of Claude Managed Agents, and every endpoint of that product required it when the beta launched on April 8, 2026. The product was introduced as a fully managed agent harness that runs Claude as an autonomous agent. It came with secure sandboxing, built-in tools and streaming over server-sent events. Through the API, developers could create agents, configure containers and run sessions.